# Troubleshooting: a Claude Tag admin can't change a setting

**Symptom.** A member on the Enterprise plan holds a custom role with the **Claude Tag Admin** permission, which delegates administration of Claude Tag in Slack, yet a particular action is out of reach. Several actions fall outside the permission by design.

**The guest setting can't be moved to Full access or Inherit.** For a scope such as a channel, the admin may set **How should Claude work in channels with guests** to **Restrict** or **Channel only**. Only an Owner can choose **Full access** or return the scope to **Inherit**.

**The Enable Claude Tag in Slack switch is unavailable.** That switch is Owner-only. An admin who needs Claude on or off can use the **Enable Claude Tag** switch for one workspace or channel, or **Respond in all channels** on the **Slack** page for every channel.

**Another Owner-only control is involved.** Ask an Owner to handle the **Allow direct messages** toggle, the restriction toggle that decides who can use Claude, pairing or disconnecting a workspace, channel name patterns and their bundles, and **Channels Claude can search**.

**Session retention can't be changed.** The **Retention period for Claude Tag sessions** setting takes the Owner role or a custom role with **Privacy** set to **Can manage**.

**The Claude GitHub App can't be installed.** Installation depends on GitHub rather than on a Claude role. It needs an owner of the GitHub organization.